**`hosts` forms in a Claude Tag domain entry**

`hosts` is the list in `match` that names the hosts a Bundle's domain entry allows or blocks in the Claude Tag API (beta, Claude Enterprise only). A host can't have a scheme, port or path. Three forms are valid:

| Form | Matches |
| --- | --- |
| `example.com` | That host only |
| `*.example.com` | Every host under `example.com` at any depth, but not `example.com` itself |
| `*` | Every host (only in an allow entry with no other host) |